**Q: Yesterday a read with `include_inherited=true` gave `reply_mode: null` and source `default`. Today the same channel shows a real mode, and my code never wrote one. Bug?**

It can be expected behavior. In the Claude Tag API (beta, Claude Enterprise organizations only), `null` with the source `{"type": "default"}` means the channel stores no reply mode. It doesn't prove that Claude is using `automatic`.

If a person chose a mode in Slack that wasn't stored, for example before the channel was set up, that mode still applies, and a later read can return it in place of `null`. So the mode you see today may have been in effect yesterday as well. A fresh choice in Slack or claude.ai can also change the value. Treat `null` as "nothing stored" and no more than that.